**Worked example: getting participant video on screen in a Zoom Video SDK Windows app**

A developer's C++ app joins a Zoom Video SDK session but shows no participant video. The fixes below come from the Windows troubleshooting guide in the Zoom plugin for Claude.

The app calls `subscribeWithView`, which subscribes to a user's video canvas with a window handle (an HWND), from the `onUserJoin` callback, and the call returns error 2. That result means the video was not ready at the moment of subscribing. The developer moves the call into `onUserVideoStatusChanged` and makes it only when the user's video is on:

```cpp
void onUserVideoStatusChanged(..., userList) override {
    for (auto user : userList) {
        if (user->GetVideoPipe()->getVideoStatus().isOn) {
            user->GetVideoCanvas()->subscribeWithView(hwnd, ...);
        }
    }
}
```

Later, with two windows to fill, the callback `onVideoCanvasSubscribeFail` fires with reason 6, TooFrequentCall. Subscribe is being called too frequently, so the developer adds a delay between the calls:

```cpp
canvas->subscribeWithView(hwnd1, ...);
Sleep(200);  // Add delay
canvas->subscribeWithView(hwnd2, ...);
```

One window still shows black. The guide gives three possible causes for a black screen: the camera was not started, the HWND is wrong, or the subscription failed silently. The developer addresses each by starting the camera, making sure the window is valid and visible, and checking the return value:

```cpp
sdk->getVideoHelper()->startVideo();

HWND hwnd = CreateWindow(...);
ShowWindow(hwnd, SW_SHOW);

ZoomVideoSDKErrors err = canvas->subscribeWithView(hwnd, ...);
if (err != ZoomVideoSDKErrors_Success) {
    std::cout << "Subscribe failed: " << err << std::endl;
}
```